`ServiceAccounts.New` and `ServiceAccounts.List`, both on the beta service `client.Beta.Organization.ServiceAccounts` of the Anthropic Go SDK, share the path /v1/organizations/service_accounts. `New` sends POST to it with `anthropic.BetaOrganizationServiceAccountNewParams` and creates a service account. `List` sends GET to it with `anthropic.BetaOrganizationServiceAccountListParams` and returns `*pagination.PageCursor[anthropic.BetaServiceAccount]`. Neither method takes a service account ID as a positional argument.

```go
client.Beta.Organization.ServiceAccounts.New(ctx context.Context, params anthropic.BetaOrganizationServiceAccountNewParams) (*anthropic.BetaServiceAccount, error)
client.Beta.Organization.ServiceAccounts.List(ctx context.Context, params anthropic.BetaOrganizationServiceAccountListParams) (*pagination.PageCursor[anthropic.BetaServiceAccount], error)
```